A developer is adding monitoring to a weekly newsletter agent. She triggers the job by hand to test her notification handler and nothing arrives. She also needs a way to pair each start with its result.

Deployment run webhooks in Claude Managed Agents (beta) are `deployment_run.started`, `deployment_run.succeeded` and `deployment_run.failed`. Only scheduled runs emit them. Manual runs do not, which is why the test stayed silent, and she needs a scheduled run to exercise the handler.

Pairing uses the run ID. Both `deployment_run.succeeded` and `deployment_run.failed` carry the same `data.id` as that run's `deployment_run.started` event. The handler can keep one record per run, keyed by `data.id`, and attach the start and the result to it. A record with a start and no result shows a run whose result event has not been received.